`READ_MAX_BYTES`, a name in the module `anthropic.lib.tools.agent_toolset`, was renamed in version 1.x of the `anthropic` Python SDK. It is now `DEFAULT_MAX_FILE_BYTES` and lives in the same module. The old spelling no longer resolves, so an upgrade from 0.x has to change the import and every place that refers to it.

```python
# 0.x
from anthropic.lib.tools.agent_toolset import READ_MAX_BYTES

# 1.x
from anthropic.lib.tools.agent_toolset import DEFAULT_MAX_FILE_BYTES
```